# What Appears in the Python Agent SDK Message Stream

In the Python Agent SDK (`claude-agent-sdk`), `query()` returns an async iterator of messages from the conversation. Several kinds of activity stay out of that stream until you opt in with a boolean on `ClaudeAgentOptions`. All three flags below default to `False`.

**Partial messages.** Setting `include_partial_messages=True` adds partial message streaming events. The SDK yields them as `StreamEvent` messages.

**Hook activity.** Hooks intercept events, and you configure them with the `hooks` option, typed `dict[HookEvent, list[HookMatcher]] | None` with a default of `None`. Configuring hooks and watching them are separate switches. To see hook lifecycle events in the stream, set `include_hook_events=True`, and they arrive as `HookEventMessage` objects.

**Subagent output.** The `agents` option, a `dict[str, AgentDefinition]`, defines subagents programmatically. When a subagent runs in the foreground, Claude Code omits its text and thinking blocks from the stream. Setting `forward_subagent_text=True` forwards those blocks. This flag requires Python Agent SDK 0.2.140 or later.

```python
import asyncio
from claude_agent_sdk import query, ClaudeAgentOptions


async def main():
    options = ClaudeAgentOptions(
        include_partial_messages=True,
        include_hook_events=True,
        forward_subagent_text=True,
    )

    async for message in query(prompt="Summarize this repository", options=options):
        print(message)


asyncio.run(main())
```

None of these flags defines what the agent can use. That is the job of options such as `agents`, `plugins` and `sandbox`. The `plugins` option is a `list[SdkPluginConfig]` that defaults to `[]` and loads custom plugins from local paths. The `sandbox` option takes a `SandboxSettings` value and configures sandbox behavior in code.